**Checking for an existing skill before building one in Claude Code**

An hour spent writing a custom `/deploy` command is wasted if someone else has already built it. In Claude Code, Anthropic's AI coding agent, people share their skills (reusable prompts that run as slash commands) by bundling them into plugins, so the command you want may be available. Five minutes of browsing can save that hour of work. To see what is on offer and install what you find in one step, type `/plugin`.